Lead-triage, a skill in Anthropic's small-business plugin, offers follow-up drafts by asking "Draft follow-ups for any of these?" On a yes, Claude is to write one email per selected lead in the owner's voice, following the shared voice profile, and show the drafts without sending. If no profile exists yet, Claude asks for three emails the owner was happy with. Should the owner decline, it drafts plain and neutral, says the drafts are un-voiced and never invents a personality. If Mail is unavailable, subject plus body are handed over in chat for pasting, which the skill counts as a complete outcome.